**If we set a 30-day retention window in Claude Enterprise, everything about a conversation disappears after a month, right?**

Not everything. A custom window, whose minimum is 30 days, governs what your members keep, but data reached through the Compliance API (the record of activity events, chat data and file content) has its own retention model. Activity feed events are kept for six years no matter what window you choose. The same six years apply to remote session transcripts, meaning sessions that ran on Anthropic's servers instead of a member's machine. Local session transcripts from Cowork and Claude Code differ: they follow your custom window if you set a finite one, and are kept six years if you don't.